Harbour staff at a ferry operator will look at an eval report for their Claude-based departures assistant. They care about how long passengers wait for a reply, and a column headed `latency_s` means little to them. The developer wants a readable heading with the unit spelled out.

Runtime measurements in the hillclimb report are described by `PerfField` entries, held in the `perf_fields` array of `state.json` (schema `hillclimb/v2`). Each entry names one runtime field to surface and has three string properties: `id`, which is always present, an optional `label` and an optional `unit`.

```json
"perf_fields": [
  { "id": "latency_s", "label": "Reply time", "unit": "s" },
  { "id": "cost_usd" }
]
```

The second entry shows the smallest form, an `id` alone. These fields describe how a run performed; graded criteria belong in the separate `metrics` array.